**Attributing spend to agents or sessions on Claude Platform on AWS**

Splitting usage or cost by Claude Managed Agents agent, environment, deployment, or session does not work through the beta Usage and Cost Analytics API on Claude Platform on AWS. Breakdowns by user profile or by Claude Tag category and user are likewise empty there. The reason is that the platform returns `null` in each row for seven dimensions: `agent_id`, `environment_id`, `deployment_id`, `session_id`, `user_profile_id`, `claude_tag_category`, and `claude_tag_user_id`.